**Memory store object returned by List Memory Stores**

A memory store object in the example 200 response of List Memory Stores (`GET /v1/memory_stores`, a beta Claude API endpoint) has eight fields: `id`, `archived_at`, `created_at`, `description`, `metadata`, `name`, `type` and `updated_at`. In this example `type` is `"memory_store"`, `archived_at` is `null` and `metadata` is an empty object.

```json
{
  "id": "memstore_01Wf3kQ8tZxB2mVr7HcJ4aNd",
  "archived_at": null,
  "created_at": "2026-03-15T10:00:00Z",
  "description": "Per-user preferences and project context.",
  "metadata": {},
  "name": "User Preferences",
  "type": "memory_store",
  "updated_at": "2026-03-15T10:00:00Z"
}
```